# Code review: weekly Claude Tag spend export

The script under review should export a week of spend for Claude Tag (Claude in Slack), per user per day, from the Usage and Cost Analytics API of a Claude Enterprise organization. Submitted version:

```bash
curl --globoff "https://api.anthropic.com/v1/organizations/analytics/cost?\
starting_at=2026-09-01T00:00:00Z&\
ending_at=2026-09-08T00:00:00Z&\
group_by[]=claude_tag_user_id&\
time_bucket_width=1d&\
limit=1000" \
  --header "anthropic-version: 2023-06-01" \
  --header "x-api-key: $ANALYTICS_API_KEY"
```

**Beta header is missing.** The path and the `group_by[]=claude_tag_user_id` grouping are right, but `GET /v1/organizations/analytics/cost` is a beta endpoint. Each request must carry `anthropic-beta: analytics-usage-cost-2026-08-24`.

**Product filter is missing.** Add `products[]=claude-tag` to limit the report to Claude's usage in Slack, such as channel work and DMs from members who haven't connected a Claude account. Please note in the export's description that the filter also includes one-to-one DMs from members who have connected an account. Those DMs bill to the sender's own seat, yet they are reported under `claude-tag`.

**Downstream parsing needs two changes.** Label the `group.claude_tag_user_id` column as a Slack user ID (for example `U0123ABCDEF`), because it is not a claude.ai user ID. Also accept null in that field, since a null row is spend with no attributed user.

Revised request:

```bash
curl --globoff "https://api.anthropic.com/v1/organizations/analytics/cost?\
starting_at=2026-09-01T00:00:00Z&\
ending_at=2026-09-08T00:00:00Z&\
group_by[]=claude_tag_user_id&\
time_bucket_width=1d&\
products[]=claude-tag&\
limit=1000" \
  --header "anthropic-version: 2023-06-01" \
  --header "anthropic-beta: analytics-usage-cost-2026-08-24" \
  --header "x-api-key: $ANALYTICS_API_KEY"
```